Marta leads a mobile backend team and has been pasting screenshots of vulnerability reports into chat. Two developers need to start fixing issues, her manager only wants to look, and her deputy should be able to run everything while she is away.

Sharing in Claude Security, Anthropic's codebase vulnerability scanner in beta for Enterprise plans, covers all three needs. Inside the project, Marta clicks "Share" and gives each member a role:

- **Full** lets a member manage findings, settings, and who has access, which suits her deputy.
- **Triage** lets a member view findings, update their status, and start fixes, which suits the developers.
- **View** is the third role, and it matches what her manager asked for.

A finding is an individual vulnerability that a scan reported. If everyone at the company should have access, Marta can also share the project with her whole organization.